Users of Claude Desktop on third-party (3P) who applied their Claude Desktop configuration locally may find that file downloads from SSH and Windows Subsystem for Linux (WSL) sessions become limited. One possible cause is a new administrator policy for Claude Code on the device. That policy is Claude Code managed settings, and the download limit is among the side effects that an administrator reviews before rolling new settings out.